**Is a Compliance API download a byte-for-byte copy of what the user uploaded?**

Not always. The file content endpoint in the Claude Enterprise Compliance API streams the content that claude.ai stored for the file, and that can differ from the upload in two ways.

An image can be served as a processed copy instead of the uploaded bytes. Some documents attached to chats, for example Word files, PowerPoint files, and some PDFs, are stored as the text that claude.ai extracted from them. For those, you receive the extracted text under the original file name, so a download named like a slide deck can contain only text. The original document is then not available through the Compliance API.